**Q: What's the minimum I have to pass to `anthropic_beta_environment` in Terraform?**

Just `environment_id`, a String. It is the only required argument of the `anthropic_beta_environment` data source in the Anthropic Terraform provider (`anthropics/anthropic`). There is also one optional argument, `betas`, a List of String. Everything else in the schema, such as `name`, `scope` and `config`, is read-only: you read those values from the data source rather than setting them.

```hcl
data "anthropic_beta_environment" "example" {
  environment_id = var.environment_id
}

output "environment_name" {
  value = data.anthropic_beta_environment.example.name
}
```

In this example, `environment_id` is the input and `name` is one of the read-only attributes that comes back.